**Q: I figured tool use with Claude was two calls: get the tool request, send the result, done. Why do Go examples wrap it in `for`?**

The response to your results can contain further tool calls, so the pattern in the Anthropic Go SDK repeats until none come back. Each pass calls `client.Messages.New`, appends `message.ToParam()`, runs every `anthropic.ToolUseBlock` and gathers the results. An empty result list ends the loop. Otherwise the results go back in a user message.

```go
for {
	message, err := client.Messages.New(context.TODO(), anthropic.MessageNewParams{
		Model:     anthropic.ModelClaudeOpus5_6,
		MaxTokens: 1024,
		Messages:  messages,
		Tools:     tools,
	})
	if err != nil {
		panic(err)
	}
	messages = append(messages, message.ToParam())

	toolResults := []anthropic.ContentBlockParamUnion{}
	for _, block := range message.Content {
		switch variant := block.AsAny().(type) {
		case anthropic.ToolUseBlock:
			output := runTool(block.Name, variant.JSON.Input.Raw()) // your function
			toolResults = append(toolResults, anthropic.NewToolResultBlock(block.ID, output, false))
		}
	}

	if len(toolResults) == 0 {
		break
	}
	messages = append(messages, anthropic.NewUserMessage(toolResults...))
}
```